**The `claude` command**

The `claude` command starts Claude Code once installation has completed. Open a terminal in the project you want to work in, then run it with no arguments:

```bash
claude
```

Claude Code responds by opening an interactive session in that terminal. This launch step is the same whether Claude Code was installed natively, with Homebrew, with WinGet, or with apt, dnf or apk.